Whether a Go request may assign a token count to Claude's reasoning depends on how new the Claude API model is. Sonnet 5+, Opus 4.7+, Mythos 5/5.1/5.2 and Fable 5/5.1/5.2 answer such a request with a 400, because the option was removed there. Sonnet 4.6 and Opus 4.6 mark it deprecated. Only on older models is it still the intended approach. The Anthropic Go SDK helper that sends this budget is `ThinkingConfigParamOfEnabled(budgetTokens)`.